A UX designer at an auto lender is sketching a multi-step application and asks for a concrete example of which fields a helping agent would see and which would be concealed. The Form Completion Assistant guide in the partner-built Zoom plugin, from Anthropic's knowledge-work-plugins repository, offers a four-step loan application for the Zoom Cobrowse SDK. Step 1 (personal information) and step 4 (loan request) have no masked fields. Step 2, identification, is masked: both SSN and date of birth carry the `pii-mask` class. Step 3, financial information, is partially masked, with bank account and routing numbers hidden while annual income and employer name stay visible. Every masked field is followed by a note for the customer.

```html
<input name="dob" class="pii-mask" type="date" placeholder="Date of Birth">
<small>🔒 This field is hidden from support agents</small>
```